Aiko has spent a year brainstorming a novel with Claude on the Max plan, and during that time she allowed her chats to be used to improve Claude. She now prefers that her drafts stay out of training, and she dreads deleting hundreds of chats one by one to get there.

Turning off the model improvement setting covers this in one step. It appears as Model Improvement in Privacy Settings. Once a Claude Free, Pro or Max user turns it off, Anthropic will not use that person's chats or coding sessions for future model training. This reaches both previous chats and new ones, so Aiko's existing brainstorming chats are included.

The change looks forward only. Her data will still be included in model training runs that are already in progress, and in models that have already been trained.